**Claude iOS app: 2024 announcement**

The Claude iOS app was announced as available in Anthropic's notice about the Consumer Terms of Service changes that took effect on May 1, 2024. Users could get it from the Apple App Store. That same terms update clarified payment and subscription management for people who had purchased a consumer subscription, such as Claude Pro, via an app.